**Q: Can I use the same header fields in any Claude Code Markdown config file? I was going to add `name` and `description` to a rule like I do for skills.**

No, every file type has its own accepted set. Skills, command files, subagents, output styles, and rules all read configuration from YAML frontmatter, the block at the top of the file, but the fields differ.

A rule is the simplest case. A `rules/*.md` file accepts just one field, `paths`, which gates the rule to matching files. `name` and `description` aren't rule fields. A rule without `paths` loads at session start, while one with `paths` loads on demand for matching files.